A regulatory affairs consultant has to stop work halfway through planning a study for a wound-care product and wants to know where the background research ended up. In Anthropic's clinical-trial-protocol skill, from the anthropics/healthcare repository, progress is saved in waypoint files, and interrupted workflows can continue from any step. The research step leaves two outputs:

```
waypoints/01_clinical_research_summary.json
waypoints/intervention_metadata.json
```

The first is created by the step and holds the research findings, at roughly 10-15KB. The second already exists as a prerequisite, holding details such as the intervention's name, type, indication and target population, and the research step updates it with regulatory information. The consultant can look in the first file for what was learned about similar trials and in the second for the intervention's record with its regulatory details added.